**How cancellation works in the Message Batches API**

In the Claude API, a Message Batch is a group of requests that is handled as one unit and has its own ID. The beta Cancel a Message Batch endpoint stops such a batch. It is a POST request to this path:

```
POST /v1/messages/batches/{message_batch_id}/cancel
```

The path has one parameter, `message_batch_id`, a string that holds the ID of the Message Batch to cancel. Cancellation is allowed at any time before the batch's processing ends.

Cancellation does not take effect instantly. Once it has been initiated, the batch moves into a state named `canceling`. While the batch is in that state, the system may still finish any requests that are already in progress and non-interruptible, meaning that they cannot be stopped partway. The cancellation is finalized after that. A caller should therefore expect that some requests can complete even though the cancel call has been sent.

In the extreme case, nothing is canceled at all. If the batch's requests were non-interruptible, the cancellation may produce zero canceled requests.

Two places report the outcome, at different levels of detail. The batch's `request_counts` object gives the total number of canceled requests in its `canceled` field. That number says how many requests were canceled but not which ones. Identifying the specific canceled requests means checking the individual results within the batch.